XML tags such as `<text>` and `<document>` wrap the input in the sentiment and classification prompts of the Claude Cookbook's JSON extraction recipe (April 3, 2024, Anthropic Python SDK). After the tagged input, the prompt names the tool outright. Neither of these two examples sets the `tool_choice` request parameter, so the tool is requested only through the prompt's wording.

```python
query = f"""
<text>
{text}
</text>
Use the print_sentiment_scores tool.
"""
```